**I ran the shell command Claude asked for. How do I hand over the output, and when do I stop looping?**

Call `client.messages.create` again, with the bash tool still declared and the conversation continued. The messages are the original user turn, the assistant turn holding the `tool_use` block (Claude's command request), and a user turn holding the matching `tool_result` (your output). With the Claude API's Python SDK:

```python
client = anthropic.Anthropic()

response = client.messages.create(
    model="claude-opus-5-6",
    max_tokens=1024,
    tools=[{"type": "bash_20250124", "name": "bash"}],
    messages=[
        {"role": "user", "content": "List all Python files in the current directory."},
        {"role": "assistant", "content": [{
            "type": "tool_use",
            "id": "toolu_01A09q90qw90lq917835lq9",
            "name": "bash",
            "input": {"command": "ls *.py"},
        }]},
        {"role": "user", "content": [{
            "type": "tool_result",
            "tool_use_id": "toolu_01A09q90qw90lq917835lq9",
            "content": "analysis.py\nprocess_data.py\n",
        }]},
    ],
)
```

Claude then either requests another command in the same session or completes its answer. Keep running commands and returning results for as long as `stop_reason` is `tool_use`.